A support agent at a scheduling-software company has a ticket from a clinic receptionist who cannot sign in, and the cause turns out to be a software defect on the login page. Login trouble sounds like an account matter, so the agent hesitates over the label.

The ticket-triage skill, part of the customer-support plugin in Anthropic's knowledge-work-plugins GitHub repository, tells Claude that root cause drives the category. A customer who can't log in because of a bug is categorized as Bug, not Account. Every ticket gets one primary category and, optionally, a secondary one, and the skill also settles a common mix: if the same message reports both a bug and a feature request, the bug is primary. The agent can paste the receptionist's message after `/ticket-triage` to get the categorized assessment.